Running `ant beta:worker poll --on-work` sets `ANTHROPIC_WORK_ID`, `ANTHROPIC_ENVIRONMENT_ID`, `ANTHROPIC_SESSION_ID` and `ANTHROPIC_ENVIRONMENT_KEY`. A Go program that handles a self-hosted managed-agents work item with Anthropic's SDK does not need to read those variables and copy them into its options. The environment worker's `HandleItem` method uses them as defaults for whichever fields are empty in `environments.HandleItemOptions`.

```go
// empty fields are filled from the ANTHROPIC_* variables
worker.HandleItem(ctx, environments.HandleItemOptions{})
```